**Metering a Claude apps gateway at contract rates**

An organization with negotiated rates can have its Claude apps gateway meter spend at those rates rather than at USD list price. There is one prerequisite: `gateway.yaml` must also contain an `admin:` block or a `managed:` policy, and with `managed:` the rates are also sent to signed-in clients. Rates are expressed as a `multiplier` and as `overrides` entries that name an `upstream` and a `model` and give `input`, `output`, `cache_read` and `cache_write` values. Both keys sit in the `pricing` block, shown here with a placeholder value:

```yaml
pricing:
  multiplier: 0.85
```